A privacy program manager has a vendor's data terms in three forms: a PDF, a link to a shared Drive document, and some clauses copied out of an email. He wonders which one he must hand over to get a review started. With the dpa-review skill in the privacy-legal plugin of Anthropic's anthropics/claude-for-legal repository, any of them works, since it accepts a file, a Drive link or pasted text. The command looks like this:

```
/privacy-legal:dpa-review customer-dpa.pdf
```

The skill's description also says to use it when the user says "review this DPA", "check this data processing addendum", "customer sent their DPA" or "is this DPA okay", or simply attaches a DPA (a Data Processing Agreement). What comes back is a draft for an attorney to review.